Ramp's code review bot is an in-house tool that the company invested in and built on Inspect, its background agents API, CTO Rahul Sengottuvelu said on Office Hours with Boris Cherny. The bot pulls from memories of things Ramp especially wants to look for. Certain teams also write their own skill files that look for particular things, which codifies knowledge they have built up over the years and lets people move a little faster.